Upgrade day for a real-estate listings agent used to mean copying scattered setup notes into a chat with Claude and hoping that they matched the version being installed. The developer wants a reference that is tied to the release in front of him.

Self-hosted Claude Managed Agents, where you run the agent server and install each release yourself, ships one. Every release's archive includes an operator guide for that version, named `operator-guide.md`. Have Claude read that file, so that Claude can help you configure and run your server and write code that connects to it.

Since each archive carries the guide for its own version, the developer takes the file from the archive that he is installing. He gives it to Claude before asking for help with the server's configuration or the listings app's connection code.